**Exercises: classifying multi-model proposals for a Claude app**

*Background.* In an eval-driven search for lower cost, a multi-model topology splits work among models such as a *lead* (the strong model in charge), an *executor* (the model doing the task) or an *advisor* (a model consulted for guidance). For each proposal, decide whether a task-shape preflight is justified.

**1.** A strong Claude model leads, and a cheap model drafts notes for it to read.

*Answer:* No. This adds a helper instead of replacing the strong model. Measurements on representative benchmark evals show the lead paying roughly an order of magnitude in its own tokens to consume such help. A cheap model saves money only by doing the work itself.

**2.** The executor has to be a non-Claude model, and the team wants a strong Claude model checking in throughout the run.

*Answer:* The constraint earns a preflight, but the shape needs changing. With an executor constrained to be cheap or non-Claude, the form that can pay is one plan call from the strong model up front and zero interaction mid-run.

**3.** An advisor is proposed for an executor that is as capable as the lead's tier.

*Answer:* No. Advisors pay when the executor is genuinely weak, below the lead's tier. The benefit also has a floor, so it does not extend to ever weaker executors.

**4.** List every documented situation that warrants a preflight.

*Answer:* There are three: an executor constrained to be cheap or non-Claude, a genuinely weak executor, and a task with a visible, checkable artifact. Elsewhere, expect one strong model at the right effort to be the answer.